For his grandparents' fiftieth anniversary, a college student wants a keepsake image built around their actual wedding photo. Stock pictures are useless to him, and he cannot remember whether the scan is on his laptop or stored online with Picsart.

Either location works with Picsart Media Studio, a Claude marketplace plugin that creates, edits, and renders videos and images in Claude. It can use the user's own media, whether that is an uploaded photo or one picked from Picsart Drive. The listing's example prompt under "Use Your Own Media" reads:

"Upload a photo or pick one from my Picsart Drive and put it in a heart-shaped frame."

He can supply the wedding photo by either route and ask for the frame. The listing adds that results can be saved to the user's Picsart Drive.